A wedding-speech drafting app calls Claude for every toast it writes, and couples' friends already log in with their Claude accounts. The cofounder reasons that since users clicked to approve the app, their accounts can now cover the cost of those drafts.

That approval doesn't stretch so far. Signing in with Claude, a Beta Service on Claude Platform, tells the app who the user is. When someone approves a sign-in, the app gains no permission to use Claude on that person's behalf and no way to bill them.

What the cofounder describes is Linked billing, a separate feature for letting customers pay for the Claude usage in a product. The speech app keeps signing in with Claude for login, and adopts Linked billing if it wants customers to pay for the Claude usage.